**Q: Can I put `*.example.com` in Additional allowed domains for Claude Code cloud sessions? Unified HIPAA configuration is applied.**

Cloud sessions will skip it. With the unified HIPAA configuration applied, an Owner adds each host by its exact name in **Additional allowed domains**, the row under the **Allow network egress** toggle at **Organization settings > Capabilities**. A working entry looks like this:

```text
registry.example.com
```

Claude Code cloud sessions skip wildcard entries such as `*.example.com`, and they also skip internal names such as those that end in `.internal` or `.local`. This row applies to sessions in **Default** and members' other personal environments, and only while **Domain allowlist** is **Package managers only** or **None**.